A podcast hosting company's integration tests left clutter behind, and a developer writing a cleanup script wonders which call wipes or edits the record of Anthropic access events kept for the company's organization. No such call exists. That record is the Access Transparency transparency log, a beta feature for eligible customers with Access Transparency enabled, and the Compliance API exposes it through six endpoints that only read. They share the base URL `https://api.anthropic.com/v1/compliance/transparency_log/`:

```text
GET /checkpoint
GET /keys
GET /inclusion
GET /consistency
GET /tile/{level}/{index}
GET /tile/entries/{index}
```

Every one is a `GET`, so the cleanup script has nothing to send that would delete or amend an entry. The developer can drop that step and use the endpoints for fetching and verifying instead. Endpoints and response shapes can change during the beta, so keep the paths in one place in the code.